**What the session allowlist entry should contain**

The allowlist entry in `/claude-api hillclimb` is the user's session-wide permission for the exact command that runs the eval of a Claude-powered app. Requested before the first unattended round, it prevents a permission prompt from stalling work that nobody is watching. It is also the loop's security boundary, since everything the command executes inherits the user's standing approval. The entry should therefore name just the runner command, and the runner's dependencies should stay pinned with a lockfile and an install such as:

```bash
npm ci
```